**A shared marketplace that comes with a source**

Some plugin marketplaces that reach Claude Code through claude.ai are git-based, and each is listed with a source. That printed source is what you add, just as you would for any git marketplace, leaving out the by-name flag `--claudeai`. If the source shown were `your-org/plugins`, the command would be:

```bash
claude plugin marketplace add your-org/plugins
```

These shared git marketplaces appear under `From claude.ai:` when you run `claude plugin marketplace list`.